**Reusing one domain list across web search and web fetch: safe?** Some of my entries point at site sections rather than whole hosts.

Not if the entries contain paths, because the two Claude API tools treat them differently. Web search supports subpaths and matches whatever follows the path, so `example.com/blog` matches `example.com/blog/post-1`. Web fetch compares the domain alone, and an entry that includes a path never matches a web fetch URL.

Give each tool its own list, with path entries for search and bare domains for fetch:

```json
[
  {"type": "web_search_20250305", "name": "web_search", "allowed_domains": ["example.com/blog"]},
  {"type": "web_fetch_20250910", "name": "web_fetch", "allowed_domains": ["example.com"]}
]
```

The fetch entry is broader than the search entry, since it covers all of `example.com` and its subdomains.